A middleware function for the Anthropic SDK, which intercepts requests and responses, is built from three parts in sequence. First is the outbound code, which runs on the way out. Second is the call that forwards the request to the next handler, meaning the following middleware or the step that sends with the HTTP client. Third is the inbound code, which runs on the way back. The function finishes by returning the next handler's response or a replacement. In Python:

```python
def my_middleware(request: APIRequest, call_next: CallNext) -> APIResponse[Any]:
    print("way out")               # part 1
    response = call_next(request)  # part 2
    print("way back")              # part 3
    return response
```